**Q: I want Claude Code to test my Electron app's signup screens. I figure I have to set up Playwright first so it has something to drive the UI with, right?**

No Playwright config or test harness is needed. With computer use enabled in the Claude Code CLI, Claude controls the app on your screen directly. Point it at your local Electron app and give a plain request:

```text
test the onboarding flow
```

Claude opens the app, clicks through signup, and screenshots each step, which gives you an end-to-end UI test from one sentence. Computer use is off by default, and in the CLI it requires macOS 14 or later and an interactive session. It is available on Pro, Max, and Ultra plans, and in public beta on Team and Enterprise plans.